**Sorting failed fallback retries into alert buckets**

*Our on-call channel gets every 400 from Claude API retries after a refusal. I'd like to route credit problems to one team and bad requests to another. Is there a separate error type to key on?*

Key on the message text. In the fallback credit beta (`fallback-credit-2026-07-01`), a refusal can carry a token that you send with the retry to a fallback model, and every error about that token starts with `fallback_credit_token:`. A 400 without the prefix comes from the fallback model's own validation of the request.

Status and type won't separate the two cases well, since token errors are normally 400 `invalid_request_error` responses. Some are documented differently: `fallback_credit_token: redemption temporarily unavailable` arrives as a 529 `overloaded_error`.